**Where does `AZURE_CLIENT_ID` come from in an AKS pod? I was about to hardcode it in my deployment's env block.**

With Entra Workload Identity on Azure Kubernetes Service (AKS), the `azure-workload-identity` webhook supplies it. The webhook reads the `azure.workload.identity/client-id` annotation on the Kubernetes ServiceAccount and injects the value into the pod, where your code reads it while fetching the Microsoft Entra token it exchanges for Claude API access.

Set the annotation to the user-assigned managed identity's Client ID:

```yaml
apiVersion: v1
kind: ServiceAccount
metadata:
  name: claude-inference
  namespace: inference
  annotations:
    azure.workload.identity/client-id: <IDENTITY_CLIENT_ID>
```

The annotation is one part of the setup. The pod must also run as this service account and carry the label `azure.workload.identity/use: "true"`.